**Creating, reading and editing a Claude Tag Slack channel**

A Slack channel resource for Claude Tag is created by a POST to /v1/organizations/claude_tag/slack_channels. Once it has an `id`, a GET to /v1/organizations/claude_tag/slack_channels/{id} reads it and a POST to that address edits it. Every one of these requests yields a `BetaClaudeTagSlackChannel`. The Anthropic Python SDK calls the three beta methods `create`, `retrieve` and `update`, all on the `slack_channels` resource.

```python
channels = client.beta.organization.claude_tag.slack_channels
new_channel = channels.create(**params)
channel = channels.retrieve(id, **params)
edited = channels.update(id, **params)
```